**Worked example: a circular reference in an LBO workbook**

Suppose an analyst asks Claude to audit an entire leveraged buyout (LBO) workbook using audit-xls, the spreadsheet-audit skill in the earnings-reviewer plugin of Anthropic's anthropics/financial-services repository. The workbook contains a circular reference.

The formula-level checks, which apply at every audit scope, would catch it first, because they cover circular references both intentional and accidental. The same pass looks for pasted-over formulas (cells that look like formulas but hold hardcoded values), cross-sheet links to cells that moved or were deleted, unit or scale mismatches such as thousands mixed with millions or percentages stored as whole numbers, and hidden rows or tabs that could hold overrides or stale calculations.

Next the loop has to be classified. Say it runs interest → debt balance → cash → interest. The skill describes that chain as a common intentional circularity in LBO and 3-statement models, so its instruction here is to verify that an iteration toggle exists and works. Were the loop unintentional, the instruction would be to trace it and flag how to break it.

Cash gets its own tests. Ending cash on the cash flow statement must equal balance sheet cash in every period, and operating, investing and financing cash flows must add up to the change in cash. Depreciation and amortization must agree between the cash flow and income statements, capital expenditure must match the balance sheet's fixed-asset (PP&E) rollforward, and working capital signs must follow movements in receivables, payables and inventory.

The skill's five LBO bugs also apply to this workbook: debt paydown out of line with cash sweep mechanics, payment-in-kind (PIK) interest failing to accrue to principal, management rollover missing from returns, an exit multiple on the wrong EBITDA (last vs next twelve months), and fees or expenses not deducted from Day 1 equity.